A newsroom tool cross-checks claims against many sources. Its developer has just allowed the agent to spread big stories over many background agents, and she is estimating cost as though only one agent were working.

That estimate is too low. In Claude Managed Agents (beta), a dynamic workflow is a program the agent writes to run many agents in phases, and the server carries it out as a workflow run. Every agent in the run uses tokens, so a large fact-check consumes tokens across all the agents involved.

Whenever the agent has `workflows: {"type": "enabled"}` in its `multiagent_20261001` block, the session should have a budget set. The budget's amount is in cents, so "500" means $5. If she would prefer to have no runs at all, she writes `workflows: {"type": "disabled"}`, since workflows are on by default for this type.